A regex that pulls three-digit numbers out of exception text is how a translation plugin for restaurant menus currently learns which HTTP error Claude returned. It can't see response headers at all.

The Anthropic Python SDK exposes both directly. When the Claude API returns an error response, the SDK raises `APIStatusError`, a subclass of `anthropic.APIError`. Its `status_code` attribute holds the HTTP status, and its `response` attribute holds the raw `httpx2.Response`, headers included. The regex can be deleted.

```python
import anthropic

client = anthropic.Anthropic()
try:
    client.messages.create(
        max_tokens=1024,
        messages=[{"role": "user", "content": "Translate: grilled octopus"}],
        model="claude-opus-5-6",
    )
except anthropic.APIStatusError as err:
    print(err.status_code)
    print(err.response)  # raw httpx2.Response, with its headers
```

This class applies only when the API responded. An unreachable API or a timeout raises `APIConnectionError`, whose detail is in `__cause__`.